Sometimes a delegating agent needs a subagent's output before it can go further. In a Claude Fable 5.1 coding agent where starting a subagent returns control at once, the launch call does not provide that pause. The lead agent therefore needs its own way to hold until a result comes in. Give it a second tool for this purpose, distinct from the launch tool: one that it can call to wait for a result.